A Claude for Government administrator who searches the admin portal for a way to suppress the older-servers warning won't find one, because no such setting exists there. No administrator action is needed to remove it: within 24 hours after it shows up in Claude Desktop, it disappears on its own. This behavior applies to the notice that reads "Claude may stop connecting to some older servers", and it is specific to Claude for Government. Claude Desktop on third-party (3P) handles hiding differently, through a configuration setting.